Chat, HTML artifacts, Notion pages, Canva pages, spreadsheets, CRM notes, draft emails and log lines are all closed to certain personal fields when Anthropic's small-business plugin is at work. The ban applies to every output, so a full bank account number or a passport number is as unwelcome in a log line as in a draft email. This comes from the heading "Never reproduced, in any output" in the plugin's shared personal-data file, `small-business/shared/personal-data.md`, in anthropics/knowledge-work-plugins.